A sales coordinator in Lyon prepares the same product briefing for French and German distributors. So far he has drafted it in English, translated it elsewhere, and then corrected the regional formatting by hand.

Claude's code execution and file creation feature removes those extra passes. Claude fully supports multiple languages in both the user interface and the files it generates, with proper formatting and regional standards. He can describe the briefing and ask for one Word document (.docx) in French and another in German, and Claude can handle both files in a single chat. The same language support covers Excel spreadsheets, PowerPoint presentations and PDFs.

The feature is available on all plans, from Free to Enterprise, on the web, Claude Desktop and Claude Mobile. He should state the structure, content and formatting he wants, then review the output.